In the Design pages of the `k12-lesson-plan-creation` skill (repository anthropics/k12-teacher-skills), an answer space is plain white space under its prompt with nothing drawn around it. The skill rules out any border, however faint, along with rounded corners and fill. Claude sizes the space by grade: a 2nd grader's answer needs close to three inches, and a 10th grader's needs at least an inch and a half.